Jonas wrote a fetcher that rejects any download lacking a checksum header. It now throws away a good share of the Artifact versions he pulls for his university lab's project archive, including every bundled one.

The rule is too strict for the Compliance API's version download, `GET /v1/compliance/apps/code/artifacts/{artifact_id}/versions/{version_id}`. That endpoint sends `Content-MD5`, a base64 checksum of the body, only for a single file stored uncompressed. A ZIP archive, which a multi-file version returns with `multi_file_format=zip`, never has the header, and neither does a single file stored compressed.

Jonas should make the check conditional. When `Content-MD5` is present, his fetcher computes the MD5 of the body and compares it with the base64 value. When it is absent, the missing header alone is no reason to reject the file, though a single-file transfer that aborts before its last chunk counts as failed.